**Eval subsets for tuning Claude Sonnet 5 review prompts**

An eval subset is a portion of your evaluations or test cases, used to check a prompt while it is being revised. For code-review prompts on Claude Sonnet 5, iterate against such a subset to validate that recall or F1 score has really improved. Recall is the fraction of real bugs that the reviewer reports, and F1 score combines recall with precision, the fraction of reported findings that are correct.